Repairing an agent while nothing of it is running takes three stages in Claude Managed Agents. The middle stage is the real work: an administrator applies the fix for the risk detection finding and updates existing sessions. It is preceded by clicking **Pause agent** on the findings page and confirming, and followed by **Resume**, confirmed with **Resume agent**. Be aware beforehand that pausing ends every session's sandbox and that resuming won't recover any of them.